**What kinds of career questions suit Claude's Web Search?**

*New to this. I'm a sophomore using Claude to plan toward UX research jobs. What should I actually be looking up with Web Search turned on?*

Three kinds of lookup fit it well: details on your target companies, recent industry events, and potential skill-building programs. Web Search lets Claude pull current information from the web, and it works best when the answer you need is quick and specific. You could ask about a travel platform you hope to join, what events happened recently in UX research, or which programs might help close a skill gap in your plan.

Enable Web Search before asking, unless you're on the new Claude experience, which has no toggle because Claude searches when it helps. Questions that need in-depth analysis belong to Claude's Research feature instead.